**Q: My AI assignments are all one-shot: students hand something in, I grade it, done. I can't tell whether anyone is improving. What would Claude Academy suggest?**

The principle you're missing is iteration. Claude Academy's Teaching AI Fluency course, in the lesson "Designing assignments for AI Fluency," describes it as building opportunities for refinement into the assignment so that a student's growth is on display. A single submission gives a student no chance to refine anything, so the change to make is to design refinement into the task itself. Iteration is one of three principles the lesson names for effective AI Fluency assignments. The other two are authenticity, meaning that assignments mirror real-world AI collaboration, and pedagogical transparency about what is assessed.